Showing that a defendant broke a statute, ordinance, or regulation satisfies only the first of four baseline elements. The plaintiff must also tie the injury to that violation through proximate cause, belong to the class of persons the statute was designed to protect, and have suffered the type of harm it was designed to prevent. This is how the claim-chart skill in Anthropic's claude-for-legal repository frames negligence per se in `element-templates.md`, where local pattern jury instructions or statutes control over every template.